The maker of a crossword-construction tool wants a backup model on call, and wants to swap which backup is named as a long puzzle session goes on. Sessions run on message threads, a beta (header `message-threads-2026-08-12`) in which the server keeps the conversation and later turns send only new messages.

On the Claude API, threads work with server-side fallback through the `fallbacks` parameter. Whether a thread uses it is settled on the create request, the one with `"thread": {"type": "create"}`. From there, either every request of the thread includes `fallbacks` or none does. What stays fixed is only the parameter's presence. Its value may differ from one request to the next, so swapping the backup mid-session is allowed. Turning the backup on or off in a continue request is not allowed, and returns a 400 error with the code `thread_fingerprint_mismatch`.